The daily check is what triggers risk detection email about flagged sessions on a self-hosted Claude Managed Agents server, and it does so only when it finds new high-risk ones. No email goes out from a check that fails or from one that reaches the spend limit. If a restart of the server fails a daily check, the email waits for the next daily check.